**Q: I've only got a few minutes before I dig into logs. Are there some fast tests that tell me whether my Zoom iOS integration is basically healthy?**

There are three, called quick probes, in the Meeting SDK iOS 5-Minute Preflight Runbook of the partner-built Zoom plugin for Claude. The first is that init/auth, meaning SDK initialization and authentication, succeeds before any join/start attempt. The second is that the join/start flow completes once on the target platform without stale state. The third is that the core media controls, which are audio, video and share, respond to expected events. The runbook is meant to be used before deep debugging.